**Q: Why check slides visually? Isn't reading the XML back enough?**

Reading back the XML, the markup underlying the slides, misses some problems. The competitive-analysis skill in the Market Researcher plugin of Anthropic's financial-services GitHub repository tells Claude to run standard visual verification checks on every slide of the competitive landscape deck. The skill's stated reason is that these checks catch overlaps, overflow and low-contrast text that don't show up when reading back the XML. The instruction closes the skill's quality checklist, which Claude runs before finishing, and it covers every slide of the deck.